**Same plugin, different app versions**

A desktop fleet manager deploys one plugin to everyone, yet Claude opens its reference files on newer machines and not on older ones. All devices limit Claude Desktop Code sessions with `allowedWorkspaceFolders`, the list of folders that Claude works in, and the plugin's install folder is outside it.

The app version is the thing to check. For some plugins, Claude's Read, Grep, and Glob tools need a minimum Claude Desktop version to read plugin files outside those folders:

* **4.23118.0** for a plugin turned on by a Claude Code managed-settings file
* **5.1231.0** for a plugin turned on by a macOS configuration profile for Claude Code or an `HKLM` registry policy
* **7.37095.0** for a plugin that a user installed from a marketplace, where `disableSideloadFlags` is `true`

If she turned the plugin on through a macOS profile, the older Macs need 5.1231.0 or later.